An average of 44 autonomous tool calls went into each threat investigation: some pulled threat intelligence, some examined identity activity, some correlated endpoint telemetry with SIEM (security information and event management) signals, some rebuilt attacker behavior from process and network data, and some linked findings between workflows. More than 120,000 such investigations were carried out in 12 months, covering the provider's entire customer base. A Claude customer case study reports these figures for Atlas, the Claude-powered platform of the managed detection and response company eSentire.